**How can an admin stop people from requesting a connector that nobody has asked for yet?**

*We're a Claude Enterprise org and there's a connector in the directory we never want to support. Nobody has requested it so far. Do I have to wait for a request before I can shut it down?*

No waiting is needed. The Set Connector Request Block endpoint of the Claude API blocks one directory connector (a connector listed in the connector directory) for the whole organization, whether or not any member has asked for it:

```
POST /v1/organizations/connector_request_blocks/{directory_connector_id}
```

Each call covers one connector, and the directory has to list it and show it to your organization. The endpoint belongs to the Connectors API, which is in beta for Claude Enterprise organizations only (not those with HIPAA readiness enabled) and requires the header `anthropic-beta: ce-connectors-2026-09-16`.